The Go backend of a crossword-publishing studio configures a Claude Managed Agents agent with an always-allow policy. In Go SDK v1 the policy literal held one line, which set `Type`. That enum is gone in v2 (API version `2026-10-21`), and the developer wonders how to build a value that has nothing left to fill in.

Go SDK v2 adds a constructor to every struct whose only field was a one-value `Type`. For this beta policy, the call is:

```go
policy := anthropic.NewBetaManagedAgentsAlwaysAllowPolicyParam()
```

When the policy is a member of a union (a struct in which one `Of…` field is set to pick the variant), a pointer to the empty struct is equally valid:

```go
OfAlwaysAllow: &anthropic.BetaManagedAgentsAlwaysAllowPolicyParam{}
```

The empty braces lose nothing, since the omitted `Type` marshals as its one value.